How many conversations break, how early do they break, and how much thinking did the measured sample replay? Those three questions describe the starting state of a Claude API integration on a model with preserved thinking, Claude Mythos 5.2 for example. The answers are the share of conversations with a break, the median and range of the first-break turn, and the slice's replayed-thinking coverage. Together they form the baseline of a preserved-thinking migration.